Agents in Claude Managed Agents are versioned, and a session can be started on one particular version. The Go code supplies both the agent ID and the version number in the `Agent` field of `anthropic.BetaSessionNewParams`, passed to `client.Beta.Sessions.New`. The Anthropic Go SDK carries the pair in `anthropic.BetaManagedAgentsAgentParams` under the union field `OfBetaManagedAgentsAgent`, spelled `OfBetaManagedAgentsAgents` in versions up to 2.16.0.

```go
Agent: anthropic.BetaSessionNewParamsAgentUnion{
    OfBetaManagedAgentsAgent: &anthropic.BetaManagedAgentsAgentParams{
        ID:      agent.ID,
        Version: anthropic.Int(agent.Version),
    },
},
```